**Q: Round 3 of my `/claude-api hillclimb` run shows `$0.00` cost and `0.0s` latency. Did my optimization just work absurdly well?**

Unfortunately not. In an eval hill-climbing round, those values indicate a bug in the runner, the program that executes the eval and records rows. Treat any of these as a runner bug and not as a result:

- a `$0.00` cost
- a `0.0s` latency
- `usage` or `latency_s` fields missing from the result rows, which are the fields behind those two columns
- a column that didn't move the way the round's change predicts

Start by opening that round's `results.jsonl` and confirming the rows carry `usage` and `latency_s`.